Producing a ready-to-return JSON body with Claude from Python takes a client, a class, a call and a print statement. The client is `Anthropic()`, the class is a Pydantic `BaseModel` that lists the body's fields, and the call names `claude-opus-5-6` with `max_tokens=1024`.

```python
from pydantic import BaseModel

client = Anthropic()


class Metadata(BaseModel):
    request_id: str


class APIResponse(BaseModel):
    status: str
    metadata: Metadata


response = client.messages.parse(
    model="claude-opus-5-6",
    max_tokens=1024,
    output_format=APIResponse,
    messages=[{"role": "user", "content": "Write an API response: request req_2abc3def has an invalid email."}],
)

print(response.parsed_output)
```

This pattern is how the Anthropic Python SDK uses structured outputs, where the reply follows the schema passed to `client.messages.parse`.